**What does Claude Enterprise actually include, and is it a flat fee per person?**

It isn't a flat fee alone. Claude Enterprise is priced on a per-seat, usage-based model, so what your people consume matters as well as how many seats you have. The organization has one consumption pool, and every user draws from it.

For coverage, the plan gives your organization Claude in chat, Claude Code, Claude Cowork, and Claude Design, plus Claude inside tools your teams already work in, including Microsoft 365, Chrome, and Slack. Because the pool is shared, admins need to manage how it's spent. Claude Code and Cowork in particular use tokens at a significantly higher rate than standard chat.